"Accepted risk → Accepted risk" reads an odd line in the change history that a wedding planning app's developer generates for security sign-offs in the company's Claude organization. The event is dated October 21, 2026, and claims the value was changed.

The line comes from an `org_security_control_attestation_updated` activity in the Compliance API's Activity Feed, which logs attestation changes on the Security posture page. Normally `action` `changed` means a save with another value, and `renewed` means a save with the same value. On or before October 23, 2026 (UTC), however, the feed could record a same-value save as `changed`. Such an activity has a `created_at` on or before that day and a `status` equal to `previous_status`. This Python check, for UTC timestamps like `2026-10-20T15:04:00.220114Z`, picks them out so the history can label them as re-saves:

```python
same_value_save = (
    activity.get("action") == "changed"
    and activity["created_at"][:10] <= "2026-10-23"
    and activity.get("status") == activity.get("previous_status")
)
```